Docker Compose and Helm are the two production deployment options for MCP tunnels on Claude Platform (research preview), which connect Claude to private MCP servers. The Docker Compose option is a hardened single-host deployment that works with or without programmatic access. The Helm option deploys to Kubernetes with automatic credential management. Both go beyond the quickstart, which uses Docker Compose with manual credential provisioning for local testing.